The Descript plugin for Claude includes audio cleanup as one of its listed features. It removes filler words and long pauses from a recording, and it reduces background noise using Studio Sound. The Claude marketplace listing for Descript, a video and podcast editor that the user directs from Claude, groups these tasks under the heading "Clean up audio."